**Q: What does /ask in the Diversion plugin actually do under the hood?**

The `/ask` command in the Diversion plugin for Claude Code investigates the AI conversations behind commits, files or features. It hands the work to a sub-agent, a helper agent that carries out the investigation. That sub-agent blames files, meaning it traces their contents back to the commits responsible. It also walks the commit log, and for any commits it discovers, it fetches the Claude Code transcripts linked to them.

This command serves the plugin's main purpose, which is linking Claude Code conversations to commits in Diversion and synced Git repositories so that you can ask why a change was made. Session recording in the plugin is off by default.